A hook in Claude Code can fail without stopping the tool call it was checking, which is called a non-blocking error. Some events stay silent about failures; `Notification`, for one, displays nothing when a synchronous command hook fails. For a hook that fires before tool execution, the sign to look for in the transcript view (`Ctrl+O`) is the hook's stderr printed beneath a notice that reads `PreToolUse:<tool> hook failed`.